To make an Anthropic Terraform provider block disregard `ANTHROPIC_API_KEY` and `ANTHROPIC_AUTH_TOKEN` and use a named `ant` CLI or workload identity federation login, give the block that name. Such a block can't also set `api_key`, `auth_token`, or `base_url`. The setting works solely on the `anthropic` platform, as does `base_url` (also settable through `ANTHROPIC_BASE_URL`). The argument taking the name is `profile`.

```terraform
provider "anthropic" {
  organization_id = "00000000-0000-0000-0000-000000000000"
  profile         = "research"
}
```